The trade-study-report skill, in Anthropic's Claude for Manufacturing plugin, requires every option (a candidate design) to be scored against every criterion in the trade-study matrix. It treats an empty cell as a gap, not a zero. Claude is told to report which option and which criterion the gap belongs to and never to impute a value to fill it. The skill's reason is that a filled-in guess cannot be told apart from a real score once it sits in the table, and it will be weighted and ranked exactly like one.